Running defensive operations at the speed that autonomous threats demand is one end of the range that a claude.com guide on AI agent security says it covers. At the other end is a tiered framework used for establishing secure foundational capabilities. Across that range, the guide promises to show how Zero Trust applies to agentic deployments (deployments of autonomous AI agents) with current threat vectors addressed. This is the stated scope of "Zero Trust for AI Agents."